**Naming Claude Opus 5.6 in Ruby, Rust and PHP**

*We have services in three languages, and I keep guessing at the model identifier. Is there one constant name for Claude Opus 5.6 that I can paste everywhere?*

The spelling differs by SDK. Ruby has the constant `Anthropic::Model::CLAUDE_OPUS_5_6`, passed to `client.messages.create`. Rust uses `Model::ClaudeOpus5_6`, with `Model` imported from `anthropic::types::messages`, and sets it on `MessageCreateParams::builder()`. In PHP, you can supply the string `'claude-opus-5-6'` as a named argument of `$client->messages->create()`.

Ruby:

```ruby
model: Anthropic::Model::CLAUDE_OPUS_5_6,
```

Rust:

```rust
.model(Model::ClaudeOpus5_6)
```

PHP:

```php
model: 'claude-opus-5-6',
```

All three select the same model. The PHP string matches the `model` value used in a direct cURL request to the Claude API.